Someone whose hands are occupied, for example while doing chores or getting ready for the day, can still work through a question with Claude by talking. Speaking takes the place of typing, listening takes the place of reading, and the whole exchange can run aloud from start to finish. The Claude feature that provides this is voice mode, currently in beta on every plan across the mobile apps, Claude Desktop, and the web.